A wedding photographer has two overdue clients. One has always paid on time, and the other has been late again and again. He wants different levels of pressure in the two emails, yet both should read as if he wrote them. He wonders whether that is one setting or two.

In the invoice-chase skill of Anthropic's Small Business plugin, it is two separate things, and the skill says both matter. The file `tone-matching.md` decides how firm the message is, working from the customer's payment history. The plugin's shared voice profile decides how the message sounds. For the photographer, payment history makes the first email gentle and the second firm, while the voice profile governs the sound of both. Claude is told to read that profile before drafting, because the reminders go out under the owner's name.